Aiko is designing a new call for the Anthropic SDK for TypeScript. Callers pick a mode from a fixed set of two-word strings, and they can cancel the operation midway. She has to choose a spelling for the strings and a name for the cancel handle.

`REVIEW.md` in anthropics/anthropic-sdk-typescript answers both in the rules for its hand-written code. A fixed set of strings is a string literal union, and a multi-word value in a hand-written one must be `snake_case`, lowercase words joined by underscores. Three things are excepted: `x-stainless-helper` tags, unions of method names, and names that an outside standard sets. For cancellation, a public `AbortSignal` parameter or option must be named `signal`.

Reviewers report a breach of either rule as Important. Aiko's modes fit none of the exceptions, so she writes them in `snake_case` and calls the option `signal`.